**Q: We run long agent loops on Claude Fable 5.1. I put my "call independent tools in parallel" instruction at the top of the prompt once. That's all I need to do, right?**

For that model in long loops, the recommended placement is different. On Claude Fable 5.1, send the parallel-calls instruction as a turn-scoped system message after each round of tool results, so it is delivered repeatedly as the loop goes on. The instruction itself is the usual one: make all independent tool calls in parallel, and call tools sequentially when one needs values from an earlier call. This delivery advice applies specifically to Claude Fable 5.1 in long agent loops.